# Recipe: label log lines with a map schema in Go

**Goal.** Have Claude Opus 5.6 label a log line and land the answer in a Go struct. The recipe uses structured outputs, which constrain a Claude API response to a JSON schema supplied in the request.

**Step 1: describe the shape twice.** The Claude Go SDK takes a raw schema as a `map[string]any`. Write a struct as well, with `json` tags that match the schema's property names.

**Step 2: nest the map.** It goes in the `Schema` field of `anthropic.JSONOutputFormatParam`, which is the `Format` of `anthropic.OutputConfigParam`, which is the `OutputConfig` of `anthropic.MessageNewParams`. Send it with `client.Messages.New`.

```go
type LogLabel struct {
	Service string `json:"service"`
	IsError bool   `json:"is_error"`
}

func main() {
	client := anthropic.NewClient()

	message, _ := client.Messages.New(context.TODO(), anthropic.MessageNewParams{
		Model:     anthropic.ModelClaudeOpus5_6,
		MaxTokens: 1024,
		Messages: []anthropic.MessageParam{
			anthropic.NewUserMessage(anthropic.NewTextBlock("Label: checkout timed out after 30s")),
		},
		OutputConfig: anthropic.OutputConfigParam{
			Format: anthropic.JSONOutputFormatParam{
				Schema: map[string]any{
					"type": "object",
					"properties": map[string]any{
						"service":  map[string]string{"type": "string"},
						"is_error": map[string]string{"type": "boolean"},
					},
					"required":             []string{"service", "is_error"},
					"additionalProperties": false,
				},
			},
		},
	})

	for _, block := range message.Content {
		switch variant := block.AsAny().(type) {
		case anthropic.TextBlock:
			var label LogLabel
			json.Unmarshal([]byte(variant.Text), &label)
			fmt.Printf("%#v\n", label)
		}
	}
}
```

**Step 3: decode.** Range over `message.Content`, use a type switch on `block.AsAny()`, and handle the `anthropic.TextBlock` case. Its `Text` holds the JSON, which `json.Unmarshal` copies into `LogLabel`.

**Before you send.** Each object in the schema needs `"additionalProperties": false`, and unsupported schema features come back as a 400 error.

**Variation.** If you want the Go SDK to transform the map for you, run it through `BetaJSONSchemaOutputFormat()`. That function belongs to the beta API.